**My request has nested fields that no `ant` flag covers. Can I hand over the whole body? And if I also pass flags, which side wins?**

Yes. `ant`, the Claude Platform CLI, reads a full request body from standard input as a JSON or YAML document. Every field in that document is sent, including nested ones with no matching flag.

Flags and the document can be used together. The CLI merges the two, and a flag takes precedence when both set the same field. In this beta agents command, the agent is named `Research Agent` even if `body.json` holds a different `name`:

```bash
ant beta:agents create --name "Research Agent" < body.json
```

The remaining fields of `body.json` go into the request alongside the flag's value.